Recording each tool call and its response for logs and transcripts is possible at one point when all calls pass through it. A company can get that point, and share it across all of its AI tools, Claude.ai among them, by placing an MCP gateway in front of its MCP servers. How well an agent performs still depends on the tools behind the gateway, whose role is to route calls. Anthropic makes these observations in "Don't let infrastructure slow down your agent build," dated December 14, 2026.